**The `modelcontextprotocol.io/task` metadata key**

`modelcontextprotocol.io/task` is the key placed in a request's `_meta` to augment that request with task execution under SEP-1686 (Tasks), a Model Context Protocol proposal created 2025-10-20.

```json
{
  "modelcontextprotocol.io/task": {
    "taskId": "786512e2-9e0d-44bd-8f29-789f320fe840",
    "keepAlive": 60000
  }
}
```

`taskId` is a required string, a unique identifier that the client generates. `keepAlive` is an optional number giving the requested duration, in milliseconds, to retain results after completion; receivers may override it. SEP-1686 is a historical record of the experimental tasks feature in the `2025-11-25` specification.